An accounting researcher named Edgar pulls company filings with Python. He wonders why Claude Code refuses a filings script that passes his account email as a plain argument, and whether his own name in a folder path will trip the same check.

Claude Code's privacy mod refuses calls that pair the address with a word that declares who is calling. Its `IDENTITY_WORD` list includes `set_identity`, `identity=` (so `EDGAR_IDENTITY=`), `--identity` and `mailto=`. It also includes site words: `sec_edgar`, `edgartools`, `browse-edgar`, `from edgar import`, `import edgar` and `sec.gov`. These catch an address given by position, with no label beside it:

```python
Downloader("Acme", address)
```

His name is safe. A bare `edgar` does not count, since a person's name or home folder can be one.